**An old alias that needs rewriting**

Ben returns to a shell profile he wrote long ago. One alias starts Claude Code with `--enable-auto-mode`, and after updating he wonders whether the line still belongs there.

It does not, because Claude Code removed `--enable-auto-mode` in v2.1.111. Auto mode, one of Claude Code's permission modes, is now in the `Shift+Tab` cycle by default. No flag is needed to make it available, and Ben can reach it in a session by pressing `Shift+Tab` to cycle through the modes.

Since he wants his sessions to begin in auto mode, the right replacement is the `--permission-mode` flag with the value `auto`:

```bash
claude --permission-mode auto
```

Ben deletes the removed flag from his alias and puts this command in its place. He makes the same edit in the setup notes he shares with new teammates.